**Two optional fields, but never both missing**

Lena is writing tests for an MCP (Model Context Protocol) server that manages translation jobs. One code path tells the client that the request is unfinished, yet includes neither a question nor any saved context. Both fields were marked optional, so the author left them out.

That response breaks the MCP 2026-07-28 specification. In Multi Round-Trip Requests, an `InputRequiredResult` has two optional fields: `inputRequests`, the map of requests the client must fulfil, and `requestState`, an opaque string the client echoes on retry. Each may be omitted on its own, but the server MUST include at least one in every `InputRequiredResult`. A response with state alone is valid:

```json
{
  "jsonrpc": "2.0",
  "id": 1,
  "result": {
    "resultType": "input_required",
    "requestState": "AEAD-protected blob"
  }
}
```

Lena's test should fail any `InputRequiredResult` that carries neither field.